The `clear_tool_uses_20250919` strategy, part of the Claude API's beta context editing feature, makes an exception for async tools. If a tool call was answered with `status: "running"`, the strategy never clears it, and it never clears any of that call's results, even once the call has ended. The call isn't counted for `keep` or for a `trigger` expressed in `tool_uses`. Its tokens remain in the prompt.